**Pruning screenshots while keeping the prompt cache warm**

Paying for a single cache write per stretch of turns, not one per turn, requires that old screenshots be replaced in a stable way. Anthropic's computer-use-best-practices quickstart achieves this by letting the kept-image count climb and then fall:

```python
cfg.image_prune_min                                  # count starts here
cfg.image_prune_min + cfg.image_prune_interval - 1   # peak, then it drops back
```

Across `cfg.image_prune_interval` turns in a row, identical old images receive identical placeholder text, which leaves the request prefix unchanged and cacheable. This behaviour lives in `computer_use/formatters.py` and is the default, selected by `cfg.image_prune_strategy = "interval"`.